"The soil-analysis agent takes part in every big seasonal run, so why can't my planner ask it one quick question?" wonders the developer of a farm-management app. She had named that agent only under `workflows`.

In the `multiagent` block of a Claude Managed Agents (beta) definition, `workflows.predefined_agents` and `subagents.predefined_agents` are independent lists of already created agents. The first serves workflows, the background programs that run many agents. The second serves direct delegation. Each begins empty, and adding an agent to one leaves the other unchanged.

She names the soil agent twice. Both lists accept the same entry forms and follow the same rules:

```json
{
  "multiagent": {
    "type": "multiagent_20261001",
    "subagents": {
      "type": "enabled",
      "predefined_agents": ["agent_01Lm4cV8yQ2tNs7XbKdR5h"]
    },
    "workflows": {
      "type": "enabled",
      "predefined_agents": ["agent_01Lm4cV8yQ2tNs7XbKdR5h"]
    }
  }
}
```

This block type can't be used on Amazon Bedrock.